A Compliance Access Key (`sk-ant-api01-...`), created in claude.ai, reaches claude.ai chats, files, and projects through Anthropic's Compliance API according to its scopes. With `read:compliance_user_data`, it retrieves them. With `delete:compliance_user_data`, it deletes them. A Console Admin API key isn't the key for this content: in the Compliance API, it works with the Activity Feed and Safety Cases only. A call beyond a key's scopes returns a 403 whose message begins with `Missing required scopes.`